An online retailer's platform team has a long-standing rule on its Kubernetes cluster: every pod may look up names through the cluster's DNS. The team is now adding a catalog-cleanup agent on self-hosted Claude Managed Agents and has restricted what agent commands can reach.

That blanket rule undermines the restriction. A network policy granting cluster DNS to all pods also covers sandboxes, the pods that run an agent's shell and file tools, and code inside them can send data out in the lookups.

This matters in two values of `egress.mode`: `closed`, where sandboxes reach only your servers and the dispatcher, and `gateway`, where they also reach listed hosts through the egress gateway. In either mode, edit any such policy so that it leaves out pods carrying this label:

```yaml
anthropic.com/role: sandbox
```